Memory tool availability covers all Claude models on the Messages API, where the tool's status is Available. The tool stores and retrieves information across conversations in files that the calling application keeps. Supported model IDs include `claude-fable-5-2`, `claude-mythos-5-2`, `claude-opus-5-6`, `claude-sonnet-5-6`, `claude-haiku-5-5` and `claude-haiku-4-5-20251001`, so a developer does not have to pick from a subset of models to use it.